**Why delayed tool results are easier to fake**

When a tool call and its result sit far apart in a conversation, other content can arrive in between, and someone who controls that content has a better chance of passing it off as the missing result. Planting text this way is a form of prompt injection. On the Claude API, the feature that creates the long gap is async tools, whose results can come back well after Claude made the call.